**Letting one MCP tool return more than 50,000 characters**

By default, Claude Code writes a successful result with no image content from a Model Context Protocol (MCP) tool to disk once it passes 50,000 characters. A developer building an MCP server can lift that persist-to-disk threshold for an individual tool, as high as 500,000 characters, which is a hard ceiling. The way to do it is to add a character count to the tool's `_meta` object in the server's `tools/list` response, under the key `anthropic/maxResultSizeChars`. Claude Code then uses the annotated value as that tool's threshold.